**If a skill comes from a mounted GitHub repo instead of the agent config, do I need to trigger it by hand?**

No trigger is required on either route. Claude Managed Agents (beta) delivers skills two ways: attached through the agent's `skills` array, or loaded from a GitHub repository mounted on the session. In both cases the agent uses a skill automatically when it is relevant to the task at hand.

A skill carries domain expertise, meaning workflows, context and best practices, and that content turns a general-purpose agent into a specialist. For the repository route, put each skill in `.claude/skills/<skill-name>/` at the repository root, one directory level deep. That directory is scanned at session start, and the agent reads a skill's `SKILL.md` when a task matches.